**User wants to fix a typo in their first message, ten turns into a Claude Haiku 5.5 chat. Harmless to edit it in place?**

Not harmless. Claude Haiku 5.5 has preserved thinking, so each thinking block you send back is tied to everything that precedes it in the request. The prefix check looks at three things ahead of the block: every earlier message, the `tools`, and the `system` prompt. Edit message one and the thinking blocks after it fail that check, which can end the request in a 400 error. Changing a tool definition or rewording the system prompt has the same effect. Treat the history as append-only: leave the original message untouched and add the correction as a new message at the end.